**Q: Signs in telemetry that developers are struggling with Claude Code?**

The Claude Code ROI guide in Anthropic's claude-code-monitoring-guide repository looks for three patterns. Long unproductive sessions run over 30 minutes with no commits. Tool rejection hotspots have more than 10 rejected edit decisions, grouped by developer and tool. API error patterns are counts of `claude_code.api_error` grouped by error and model. Its pseudocode combines them:

```
problemPatterns = {
  longUnproductiveSessions = filter(
    duration > 30min AND claude_code.commit.count == 0,
    group by (developerId, sessionId)
  ),
  toolRejectionHotspots = filter(
    claude_code.code_edit_tool.decision{decision="reject"} > 10,
    group by (developerId, tool)
  ),
  apiErrorPatterns = group by (error, model) {
    count(claude_code.api_error)
  }
}
```

The first pattern is grouped by developer and session, so each flagged result points to a particular person's session.